# A conversation about models and async tools in a multi-agent setup

Priya was reviewing a C# service that Tomas had built on Claude Managed Agents, which is in beta under the header `managed-agents-2026-04-01`. His agent listed two predefined agents and also had an advisor. He set `AsyncTools` (the C# and Go spelling of `async_tools`; Java and PHP use `asyncTools`) when creating each session.

**Priya:** Which models have to support async tools for creation to succeed?

**Tomas:** The main agent's model, evaluated after any configuration overrides are applied. Then the model of every predefined agent that it lists.

**Priya:** One of the two is a fallback that almost never starts.

**Tomas:** The API checks it anyway. Being listed is enough, even if the session never starts that agent. The advisor's model is the one that isn't checked.

**Priya:** What happens when a checked model fails?

**Tomas:** A 400 comes back with the code `async_tools_unsupported`, and the message contains `does not support async tools` and names the model. I either switch to a model with support or omit `AsyncTools`.

**Priya:** So after creation, the model can't cause trouble?

**Tomas:** It still can. While the session runs, the Messages API may refuse async tools for the thread's model, or for our organization. That shows up on the session's stream as `model_request_failed_error`. Other failed model requests have that type too, so a refusal is one cause to check among several.

**Priya:** And the recovery?

**Tomas:** Interrupt the agent, which ends the scripts it still has open. Then create a new session without async tools, or one with a supported model if the model was the cause.